**Lab notebook: tuning thinking depth on Claude Opus 4.5**

Goal: find a thinking setup for a proof-checking assistant built on `claude-opus-4-5-20251101` through the Claude API. It uses extended thinking, where `budget_tokens` fixes a thinking budget.

**Run 1, varying effort only.** I held the budget at 4,000 and changed effort, expecting it to be the dial for thinking depth. That was the wrong variable. With extended thinking, `budget_tokens` decides how deep the thinking goes. Effort still matters on Claude Opus 4.5: it shapes the whole response and works in combination with the budget. For depth, the budget is the setting to sweep.

**Run 2, varying the budget inside one conversation.** I stepped from 4,000 to 8,000 between turns, and cache hits fell to zero. The budget value is part of the cached prompt, so the new number made the cached messages miss. New procedure: one budget per conversation, and a fresh conversation for each value under test.

**Bounds for the sweep script.** Three kinds of budget return a 400 `invalid_request_error`, so the script skips them:

1. Any value under 1,024.
2. Any value equal to or above `max_tokens`, when interleaving (thinking after tool results) isn't in effect.
3. Any value above the model's context window, when the `interleaved-thinking-2025-05-14` beta is sent.

My runs don't send that beta, so the first two bounds apply. With `max_tokens` at 12,000, the candidates are 1,024, 2,000, 4,000 and 8,000.

**Next step.** Pick a budget from the sweep, hold it constant, then adjust effort for the response as a whole.